# Counting threads: a sizing exercise for async Claude streams in Java

A report generator built on the Anthropic Java SDK opens several asynchronous streams to Claude at once. The question is which threads run the stream handlers, meaning the code passed to `subscribe()`.

**Case 1: nothing configured.** Each client has its own cached thread pool `Executor` for async streaming, so the thread that starts a stream is not blocked.

**Case 2: one stream on its own executor.** Pass the executor as the second argument of `subscribe()`:

```java
Executor executor = Executors.newFixedThreadPool(4);
client.async().messages().createStreaming(params).subscribe(
    chunk -> IO.println(chunk), executor
);
```

**Case 3: a setting for the whole client.** Use the builder method `streamHandlerExecutor`:

```java
AnthropicClient client = AnthropicOkHttpClient.builder()
    .fromEnv()
    .streamHandlerExecutor(Executors.newFixedThreadPool(4))
    .build();
```

The arithmetic in case 3 follows from one rule: an async stream keeps a `streamHandlerExecutor` thread from start to end. Four open streams fill a pool of four.

Now suppose that the same four-thread pool were also given to `completionExecutor`, the executor that starts async requests and processes their responses. Four long reports would hold all four threads, and every other async call would be delayed. For this reason a single bounded executor must not be passed to both methods.

**Knowing when a stream has ended.** Chain `onCompleteFuture()` after `subscribe()` to get a future for the end of the stream. A `.whenComplete((unused, error) -> ...)` callback on it sees a null `error` after success and a non-null `error` after failure. Code that simply needs to wait can call `.join()` on that future.